When some people in an organization on the Claude Team plan carry heavier workloads than their colleagues, the seat type that gives them more usage is the Premium seat. The difference is the amount of usage, not access to the terminal coding tool: each Team plan seat, Premium or not, already comes with Claude Code.